**Q: Every Go snippet I've seen for Claude has the API key written into `NewClient`. I assumed that's mandatory, but I'd rather not put it in my source. Do I have to?**

No. The Anthropic SDK for Go has a default: when you don't pass a key, it takes the value of the `ANTHROPIC_API_KEY` environment variable, read with `os.LookupEnv("ANTHROPIC_API_KEY")`. Set that variable in the environment where your program runs, and create the client without a key option:

```go
client := anthropic.NewClient()
```

You need `option.WithAPIKey`, from the package `github.com/anthropics/anthropic-sdk-go/v2/option`, only when you want to supply the key explicitly in code, as in `anthropic.NewClient(option.WithAPIKey("my-anthropic-api-key"))`.